Now and then, a theatre box office chat dies mid-sentence with a missing-key error. Its developer reads the raw streamed events and files each one under its block number.

The cause is visible in Anthropic's web search streaming example for the Claude Messages API on `claude-opus-5-6`. Text blocks, before and after the search alike, open with a `content_block_start` containing `{"type":"text","text":""}`. They are then filled by `text_delta` deltas that carry the block's `index`. A `ping` event has no `index` and can land between those deltas:

```sse
event: content_block_delta
data: {"type":"content_block_delta","index":0,"delta":{"type":"text_delta","text":" the current weather in New York City for you"}}

event: ping
data: {"type": "ping"}

event: content_block_delta
data: {"type":"content_block_delta","index":0,"delta":{"type":"text_delta","text":"."}}
```

Checking `type` before reading `index` solves it: skip pings, and append each `text` to its block. These are server-sent events, which Amazon Bedrock's `bedrock-runtime` endpoint does not stream in plain form.